**Autonomous agent loop on the Claude API, no human involved, turns a few seconds apart. Which prompt cache duration?**

Stay on the 5-minute default, whichever Claude model you run. Turns that arrive seconds apart fall well inside the 5-minute lifetime, so the 1-hour duration adds a higher write price (2x the input price rather than 1.25x) for lifetime that the loop doesn't need.

In Anthropic's tests of a small bug-report triage agent with no pauses, the default cost about 19% less than the 1-hour setting on Claude Sonnet 5.5. On Claude Opus 5.5 it cost about 15% to 18% less. The longer duration becomes worth considering when some turns follow a pause of more than 5 minutes.